Whenever Daniel edits the instructions for his general-knowledge chat widget, he types whatever question pops into his head and reads Claude's reply. The questions differ every time, so he can't compare today's result with last week's.

He is missing an evaluation dataset, which is step 2 of the prompt evaluation workflow in the Claude Academy course on Claude with Amazon Bedrock. An evaluation dataset is a collection of sample inputs that get merged into the prompt template. Consider this Python template:

```python
prompt = f"""
Please answer the user's question:

{question}
"""
```

Its only input is the user's question, so the dataset is a collection of different questions. The course's example uses three:

- What's 2+2?
- How do I make oatmeal?
- How far away is the Moon?

Daniel writes down his own set and runs every version of his prompt against those same questions.